**Q: Can I use Claude Code from my phone?**

Yes. The Claude app for iOS and Android is the mobile surface for Claude Code, intended for kicking off tasks and keeping an eye on them when you're away from your computer.

It reaches two kinds of session. Cloud sessions are available straight from the app. For local sessions, meaning ones where Claude runs on your own machine, you use Remote Control, the Claude Code feature that lets another device start or drive a session on that machine. So a task that lives in the cloud and a task running on your own computer can both be handled from the phone, each through its own route.